**Attaching a workspace to a federation rule, or detaching it, in Rust**

To attach a workspace to a federation rule, the request is a `POST` to `/v1/organizations/federation_rules/{federation_rule_id}/workspaces`, which yields a `FederationRuleWorkspace`. A `GET` there shows the workspaces that the rule has, as `Page<FederationRuleWorkspace>`. Detaching one needs the workspace ID at the end of the path: `DELETE /v1/organizations/federation_rules/{federation_rule_id}/workspaces/{workspace_id}`, answered with `WorkspaceRemoveResponse`. In the Anthropic Rust SDK these are `add(WorkspaceAddParams)`, `list(WorkspaceListParams)` and `remove(WorkspaceRemoveParams)`, all found on `client.organization().federation().rules().workspaces()`.

```rust
// WorkspaceListParams -> Page<FederationRuleWorkspace>
client.organization().federation().rules().workspaces().list(list_params).await
// WorkspaceRemoveParams -> WorkspaceRemoveResponse
client.organization().federation().rules().workspaces().remove(remove_params).await
```